Existing data retention arrangements come first when an organization plans to prove to Anthropic that it administers a cloud account used with Claude. An account that already carries a data retention exemption or zero data retention (ZDR) needs a conversation with the Anthropic account team before any linking. So does an organization that offers its end customers ZDR. The procedure for a linked cloud account reflects this order, as its first step is "check for reasons to wait".